**Choosing the labels for a job status badge**

A front-end developer is adding a status badge to an internal dashboard where editors submit bulk proofreading jobs to Claude. His draft lists "queued", "running", "done" and "failed", guessed from other systems.

The jobs run on the Claude API's Message Batches API, and the `MessageBatch` object returned by `POST /v1/messages/batches` reports its state in `processing_status`. That field has three possible values: `"in_progress"`, `"canceling"` and `"ended"`. None of them means queued, and a batch begins processing immediately once created. None means failed either. Processing ends when every request has succeeded, errored, been canceled or expired, so `"ended"` alone does not say how the requests fared. His badge needs three states, and for outcomes he can show `request_counts`, the object's tally of requests by status.